A rule that should hold across all of a user's Claude Cowork tasks, such as which sources Claude checks first, goes in a field found by opening Settings and searching for "instructions". The search may show one field or two. When Global instructions appears as its own separate field, rules for Cowork tasks belong there. Otherwise the place to write them is Instructions for Claude, the level of instructions that covers each task the user runs.